Porting code from the Claude API to another platform can land on a model that the destination does not list for thinking budgets. Take a Messages API call to Claude Sonnet 4.6 with a reasoning token budget: it is deprecated on the Claude API and on Amazon Bedrock (bedrock-runtime), and has no listing on plain Amazon Bedrock or Azure-hosted Microsoft Foundry, which name only Claude Haiku 4.5. Model and platform together determine support for extended thinking, the legacy setting `thinking.type: "enabled"` with `budget_tokens`.